A sales manager expects the plant's assistant to pull last year's price offers straight from the business system and is puzzled that it relies on documents. Her plant runs Infor M3, and the Claude for Manufacturing skills do not call three M3 transactions:

```
MMS200MI_GetItmPrice
OIS100MI_SearchQuotation
OIS100MI_SearchLine_LimitedOutput
```

Because `OIS100MI_SearchQuotation` is not called, quote history comes from prior quotes in documents only. Because `OIS100MI_SearchLine_LimitedOutput` is not called, customer order lines cannot be found by search; they come from delivery lines, read with `MWS411MI_LstDelLnByOrd`, and from the material plan. The skills are told to state in their output which input fell back and why. For her past quotes to count, they need to be among the plant's documents.